Priya, a data engineer on a Mac, notices that Claude ran a script in her project without any prompt, and that the script read a configuration file from her home directory, well outside the project. She wonders whether something is misconfigured.

This is the expected behavior of the Code session sandbox in Claude Desktop on Claude for Government. A sandboxed shell command runs without asking first by default. It may create or modify files in three places: the session's folder, any other folders that **Allowed workspace folders** permits, and temporary locations. Reading is broader, since a command can open any file on the device that Priya's account can open. To narrow reads, the **Block reads outside workspace folders** setting has to be on, and it requires Claude Desktop 1.46388.1 or later.